**Audit logs and data retention (Claude Enterprise)**

Audit logs on a Claude Enterprise plan automatically track all retention-related actions and changes. Retention here refers to the custom periods that determine how long Claude stores an organization's chat and project data. The organization can access these logs to monitor two kinds of activity: changes to retention settings and data deletion events.